# The closing stages of `/ip-clause-review`, in sequence

Once the individual clauses have been reviewed, the `/ip-clause-review` skill in the ip-legal plugin of Anthropic's claude-for-legal repository gives Claude the following sequence.

**Step 4: consistency.** Among its checks is what happens to the license on termination. A license that is pulled back and a paid-up license that survives are both defensible, so the test is whether the result matches the parties' intent. Conflicts in IP allocation with a related statement of work, order form or side letter are flagged.

**Step 5: jurisdiction.** Claude flags moral rights, work-for-hire, implied license and patent indemnity exclusions where they arise. It states the governing jurisdiction and whether the practice profile marks it standard, escalate or never. On work-for-hire, the skill explains that US doctrine is statutory (17 U.S.C. § 101) and limited to enumerated categories for independent contractors, that the UK implies assignment for employees but not always for contractors, and that civil-law jurisdictions differ again.

**Redline sizing.** Proposed edits stay as small as possible. The skill reasons that wholesale replacement is aggressive, forces a full re-read and discards acceptable drafting, while surgical edits convey specific asks and are quicker to accept.

**Step 6: assembly.** The work-product header, which varies by user role, is prepended from `## Outputs` in `~/.claude/plugins/config/claude-for-legal/ip-legal/CLAUDE.md`. The review date, the company's IP side (Granting / Receiving / Both) and governing law come next. The sections then run: two-sentence bottom line with severity counts and named approver, assignment gap check, clauses from Critical to Low, cross-clause consistency, jurisdiction note and approval routing.

**Distribution.** Because the memo inherits the agreement's privileged or confidential status, it stays within the privilege circle, and the header comes off before external delivery.